**Scopes requested during step-up re-authorization**

Step-up re-authorization is what Claude runs when an MCP server answers a signed-in user's tool call with `403` and `error="insufficient_scope"`. The scopes Claude requests then are the union of two sets. One set is whatever the `scope` parameter of the `403` challenge names. The other is the discovery scope, meaning the `scope` parameter on the server's initial `401` `WWW-Authenticate` response, or, when the server sends none there, the `scopes_supported` field of its protected resource metadata (the RFC 9728 document describing the MCP endpoint).